A contractor is booked for one evening to migrate the sandboxes behind a wedding-planning assistant, and she asks what should be ready on arrival. The assistant runs on self-hosted Claude Managed Agents in Google Kubernetes Engine (GKE), whose automatic upgrades replace the Agent Sandbox add-on's `v1alpha1` API with `v1beta1`.

The move to `v1beta1` has these requirements:

- **Access:** cluster administrator rights.
- **Helm:** either Helm 3, or Helm 4.1.1 or later. She can't use an earlier Helm 4.
- **Server:** one that already runs the latest release of self-hosted Claude Managed Agents.
- **Files:** that same release's archive, because the `helm upgrade` for the sandbox chart runs from its top directory.
- **Images:** that release's images, already pushed.

Any automated sync, such as Argo CD's, must also be turned off until its source matches her changes.